**Blameless review: a gateway token pasted into a bug ticket**

*What happened.* An engineer's calls from `ant`, the Anthropic CLI for the Claude API, were failing through the team's gateway. The gateway expected a token, which the engineer supplied in `ANTHROPIC_CUSTOM_HEADERS`. To see the traffic, they ran:

```sh
ant beta:agents retrieve --agent-id agent_01... \
  --base-url "$GATEWAY_URL" --debug 2> debug.log
```

The global `--base-url` flag sent the call to the gateway instead of the default API host, and `--debug` wrote the HTTP exchange to stderr. The engineer saw that `Authorization` was masked, assumed that the rest was clean, and attached the file. The gateway token was readable in it.

*Why.* Redaction under `--debug` covers a fixed list of request headers: `Authorization`, `X-Api-Key`, `Cookie` and a few others. Any request header outside that list prints as sent. So does every response header, and so do both bodies, which can hold prompts, uploaded files or vault secrets.

*A false lead.* The first theory was a missing beta header. Agents are a beta resource, but a command under the `beta:` prefix makes `ant` attach the right `anthropic-beta` header automatically. `--beta <header>` exists to override that choice, and nothing here called for it.

*Changes agreed.*

1. Read a `--debug` log from top to bottom before it leaves the machine.
2. When only the API's error is needed, shape that instead of dumping all traffic. `--format-error` chooses how an error response prints, and `--transform-error` runs a GJSON path (a field-selection expression) over it. They are the error-side twins of `--format` and `--transform`.